A university lecturer preparing a class on AI and society wanted to explain why an AI company would study how its own products are used, and whether it can do so without prying into people's lives. Anthropic gives two reasons for its aggregated, privacy-preserving analysis of data: to gain insight into the real-world impacts of AI systems, and to understand the usage patterns of its products. It does this work while maintaining user privacy and the confidentiality of sensitive information. Clio is one example of this approach, a system that surfaces important trends and behaviors without compromising individual privacy or customer confidentiality. The lecturer should also mention the exception: a different version of Clio, used to improve Anthropic's safety systems, produces results that can be linked back to individual accounts, under strict access controls.